`access: "read_only"` on a Claude Managed Agents `memory_store` session resource is enforced differently depending on the sandbox. A memory store (public beta) is a persistent set of text documents exposed to the agent as a directory. On cloud sandboxes, the setting makes the mount read-only at the filesystem level. On self-hosted sandboxes, the worker's `write` and `edit` tools and the upload path enforce it, which leaves `bash` able to alter the local copy.